**Q: I added our server's SSH alias to `sshHostAllowlist`, and Claude Desktop still blocks the remote session. Isn't the alias enough?**

No. An entry that lists only an alias doesn't allow the host. `sshHostAllowlist`, the setting that controls which hosts Claude Desktop's SSH remote sessions can reach, needs the `HostName` that the device's `~/.ssh/config` resolves the host to.

Open `~/.ssh/config` on the affected device, find the `HostName` value that the alias resolves to, and list that name in the allowlist. If the card "Your organization doesn't allow this SSH connection" still appears afterward, read its details: the missing entry can also be a jump host on the way to the server.